**Finding the cancel-by date for a SaaS subscription**

To get the date by which a subscription must be cancelled, subtract the notice period in days from the end of the initial term. Anthropic's claude-for-legal repository applies this arithmetic in the record its saas-msa-review skill sends to renewal-tracker: `initial_term_end` minus `notice_period_days`, stored as an ISO date in `cancel_by_effective`. The way the price is set at renewal is copied as the contract states it, and that wording goes in `price_on_renewal`. Both fields sit in the commercial-legal plugin's renewal register.

```yaml
initial_term_end:     [ISO date]
notice_period_days:   [integer]
cancel_by_effective:            [ISO date — initial_term_end minus notice_period_days]
price_on_renewal:     [mechanism as written]
```